**Q: Our app puts the same long manual in the system prompt of every Claude API call, and the bill is growing. Is there a feature for this?**

Use prompt caching. It caches large context, such as a long document in the system prompt, in order to reduce costs. You turn it on with `cache_control`. The recommended way in the Anthropic Python SDK is to pass it at the top level of the request, which caches the last cacheable block:

```python
import anthropic

client = anthropic.Anthropic()
response = client.messages.create(
    model="claude-opus-5-6",
    max_tokens=16000,
    cache_control={"type": "ephemeral"},
    system="You are an expert on this large document...",
    messages=[{"role": "user", "content": "Summarize the key points"}]
)
```

Keep the manual's text identical between calls. Caching matches on the prefix, the leading part of the request, and a change there invalidates everything that follows it.